**Reviewing a colleague's PR for Claude Managed Agents. He overrides `model` on the session and says the override merges with the agent's settings, so `effort` is inherited. Correct?**

He is mistaken about `effort`. With the `agent_with_overrides` form of a session's `agent` field, the agent's own `effort` setting is not carried over. An override like this one runs Claude Opus 5.6 at that model's default effort level, whatever the agent specifies:

```json
{
  "type": "agent_with_overrides",
  "id": "agent_abc123",
  "model": { "id": "claude-opus-5-6" }
}
```

The fix is small. An `effort` placed inside the `model` override, next to `id`, is applied to the session. If the PR intends to keep the agent's level, it has to repeat that value there. This behavior is part of the Managed Agents beta API (`managed-agents-2026-04-01`).